**`group_type=files` returns nothing. Did I get the filter value wrong, or is my key missing a permission?**

Your value is valid, and the empty result is by design. In the Claude Rate Limits API, `group_type` is the query parameter that restricts a list response to one category. It accepts `files`, `skills`, and `token_count`, but each of these yields an empty `data` list. Neither the organization list endpoint nor the workspace list endpoint returns limits for the Files API, the Skills API, or the Token Counting API.

Switching endpoints won't change the outcome, so a gateway can't read those three APIs' limits from these calls. The remaining accepted values are `model_group`, `batch`, and `web_search`.